**Matching many shell commands with one Claude Code permission rule**

One permission rule can cover a family of Bash commands, such as those that begin with `npm`, those that end in `install`, or `git` commands that end in `main`. Claude Code 2.1.0 made such patterns possible on January 7, 2026. The mechanism was wildcard matching for Bash tool permissions, with `*` allowed anywhere in the rule.

```
Bash(npm *)
Bash(* install)
Bash(git * main)
```